**Experienced with OAuth, new to Anthropic's. When the Claude revocation endpoint gives me just a status code, which ones are worth retrying?**

Some Claude Platform OAuth (beta) revocation refusals carry only a status. The body might not be JSON, and when it is, `error` is an object, not a string.

Retry with backoff:

- `429`: too many failed requests came from your IP address.
- `500`: `auth.claude.com` failed to process the request. Contact Anthropic support or your account team if it keeps happening.
- `503`: the request didn't finish. Use the same parameters and a new client assertion.

Don't retry:

- `400`: a parameter is longer than its limit, so correct the request.
- `501`: Anthropic has turned the endpoint off. Contact support or your account team.